**Q: First message on the Zoom RTMS media socket?**

Send a Media Handshake Request, msg_type 3, and include `media_params` in it. The media server replies with a Media Handshake Response, msg_type 4. This exchange opens the media WebSocket, the data-plane connection in the two-phase RTMS design documented by the Zoom plugin in the anthropics/knowledge-work-plugins repository. It is distinct from the handshake on the signaling WebSocket, which uses msg_type 1 and 2. Once the media handshake is complete, the client sends Client Ready (msg_type 7) on the signaling socket.